**I assumed the BusyCal plugin could only read my calendar and that Claude couldn't add anything new. Is that the case?**

No, the BusyCal plugin for Claude can create calendar items too. Four of its tools do this: `create_event` for events, `create_task` for tasks, `create_natural_language_item`, and `duplicate_item`. The name of `create_natural_language_item` points to creating an item from natural language, and `duplicate_item` points to copying an item. Creating and updating calendar items is one of the plugin's stated functions, carried out through BusyCal on your Mac.